**Research mode in Claude as a tool with citations**

Research mode in Claude is an example of a tool with citations enabled. Citations give the user sources to check against the specific facts that come back. Claude Academy's lesson on Next Token Prediction suggests Research mode for re-running a request for checkable specifics, such as exact figures, an author or a URL, and then scoring the answer again to see whether having sources changes the score.